An automated test that calls Claude with an end-customer identifier and passes on any successful response proves less than it appears to. On Claude Models on Google Cloud (Google managed) and Amazon Bedrock, success doesn't establish that the user profile ID in the request matches a user profile you own. Both platforms do turn some requests away: a malformed ID gets a `400` (for Amazon Bedrock, on requests that can carry the ID), and a profile with an open restriction or ban can have its requests refused. Send only IDs of profiles you created, from accounts and projects you linked.